Common language runtimes, databases and command-line tools are already present when an agent starts work in a Claude Managed Agents (beta) session that uses a cloud environment. A developer planning a task such as running a test suite against a local database should check what is included before arranging to install anything. This preinstalled software comes with cloud sandboxes, the isolated Linux containers created for sessions of a `type: cloud` environment.